Going from an existing agent to a session in a cloud sandbox takes two steps with the Python SDK for Claude Managed Agents (beta). First describe the sandbox, under a name unique and descriptive enough to distinguish it from your other environments:

```python
environment = client.beta.environments.create(
    name="python-dev",
    config={
        "type": "cloud",
        "networking": {"type": "limited", "allow_package_managers": True},
    },
)
```

Then hand the resulting ID, a string, to the session through `environment_id`:

```python
session = client.beta.sessions.create(
    agent=agent.id,
    environment_id=environment.id,
)
```

The methods involved are `client.beta.environments.create` followed by `client.beta.sessions.create`.